Someone looking for a structured course on what AI can do and where it falls short can find one at academy.claude.com. Claude Academy lists it among its courses under the title "AI Capabilities and Limitations". A learner moves from an introduction through topic lessons and "Try It Out" lessons, then finishes with one quiz.